**Precedence among collector configuration channels for Office agents**

Precedence decides which value Office agents use when several channels supply `otlp_endpoint` or `otlp_headers` for a custom OpenTelemetry collector in a direct provider deployment on Microsoft Office (Amazon Bedrock, Google Vertex AI, or a gateway). Later channels override earlier ones. Manifest URL parameters are read first, Entra ID token claims second, and the response from the organization's bootstrap endpoint last. The bootstrap response therefore wins.